**Context needed to propose a good change from eval results**

Transcripts are only part of what goes into a proposed edit to a Claude-powered app during eval hill-climbing. Per-case scores on every metric come from `results.jsonl`, and each case's history over earlier rounds comes from `trajectory/scores.tsv`, both restricted to train rows. The proposer also needs the artifact as it currently stands, the agreed list of what is in scope and off-limits, and the round's target metric. For the first round that metric is the initial goal, accompanied by guardrail metrics that have to hold. All of this goes to the analyzer subagent.